Over two semesters, a university help-desk bot has collected tools for timetables, room bookings, printing credit and much more. The C# developer wrote a crude keyword filter to pick tools per question and would prefer that Claude look them up itself.

Tool search covers this, and the Claude API C# SDK offers it as a non-beta feature on `client.Messages.*`. The class is `ToolSearchToolRegex20251119`, wrapped in a `ToolUnion`:

```csharp
Tools =
[
    new ToolUnion(new ToolSearchToolRegex20251119
    {
        Type = ToolSearchToolRegex20251119Type.ToolSearchToolRegex20251119
    })
],
```

The initializer is required. `Type` must be set explicitly, to `ToolSearchToolRegex20251119Type.ToolSearchToolRegex20251119`. This differs from declarations such as `new MemoryTool20250818()` or `new WebSearchTool20260318()`, which are written with empty parentheses, so copying their pattern would leave `Type` unset.